**What connects to api.devexpress.com in Dx Xaf**

The host `api.devexpress.com` is named on the Claude marketplace page for Dx Xaf, a plugin of skills for the DevExpress eXpressApp Framework (XAF). Anyone checking which part of the plugin reaches that address will find it among the included items, where the component that connects to it is called Dxdocs.